**Troubleshooting: tool input will not parse while streaming from the Claude API**

*Symptom.* A client streams a response from the Claude API, and Claude calls a tool. The client passes each `content_block_delta` event to a JSON parser and gets errors or incomplete input.

*Cause.* A streamed tool use content block does not arrive whole. The evaluation set in the Claude Cookbook's Retrieval Augmented Generation guide (July 2, 2024) describes the behavior: the block is sent as partial JSON strings spread across `content_block_delta` events. Each string is only a piece of the tool's input object.

*Check the delta type.* The same evaluation set lists two types of content block delta. A text delta holds a text string. An input JSON delta has a `partial_json` field, which holds part of the JSON object for the tool's input. Confirm that the client tells them apart and is not treating `partial_json` as finished data.

*Fix.*
1. Append every `partial_json` string to a buffer as it arrives.
2. Wait for the `content_block_stop` event.
3. Parse the accumulated string as complete JSON at that point, using Pydantic or the SDK helpers.

*How this was tested in the guide.* Both streaming topics were questions in the guide's recorded end-to-end evaluation, where Claude 3.5 Sonnet judged answers written by Claude 3 Haiku against reference answers. The answer on tool use streaming added an example of the delta structure. The answer on delta types was worded differently from its reference and also mentioned `content_block_stop`. The judge marked both correct, because it accepted rephrasing and extra detail whenever an answer omitted nothing critical and contradicted nothing in the reference.